**I mostly live in agent view these days. Can plain `claude` open that for me instead of a fresh chat?**

Yes, through the Claude Code global config key `defaultToAgentsView`. It is a Boolean that defaults to `false`, which makes `claude` with no arguments start a new conversation. Set it to `true` in `~/.claude.json` and the same command opens agent view:

```json
{
  "defaultToAgentsView": true
}
```

The exception is when agent view is turned off: the key doesn't open it then. In `/config` the option is labeled **Open agents view by default**, and it appears unless agent view is turned off. Claude Code ignores the key in `settings.json`.